Reading the Activity Feed or using the beta Safety Cases API with AWS credentials becomes possible on Claude Platform on AWS once a setting has been switched on in the Claude Console. The person making that change needs the Admin role, and the IAM action `UpdateComplianceSettings` is required as well. What they enable is the Compliance API.